Hard-coding 1000000 and 128000 as the limits of Claude Opus 4.8 is unnecessary, since a Python program can read both numbers live. The larger one is the context window and the smaller one is the output limit. The Claude Models API returns them as integers named `max_input_tokens` and `max_tokens`, and the Anthropic Python SDK fetches them with `client.models.retrieve`, passing the exact model ID `claude-opus-4-8`.

```python
opus = client.models.retrieve("claude-opus-4-8")
print("context window:", opus.max_input_tokens)
print("output limit:", opus.max_tokens)
```